**A 400 error when confirming a custom tool**

A 400 error is what Claude Managed Agents returns when an app sends `user.tool_confirmation`, the allow-or-deny event, for a custom tool. A session parked on a custom tool is waiting for the tool's result rather than for approval. The assistant-ui quickstart in anthropics/claude-quickstarts shows the difference: its `always_ask` `bash` tool is answered with a confirmation, while its custom `show_chart` tool never is. The event that resumes a session after a custom tool call is `user.custom_tool_result`.